Before shipping an integration that reads the credentials in a Claude Tag Bundle, Dmitri, a QA engineer, is drafting failure tests. So far he has a single case labelled "access denied" and wonders whether that is enough.

It is too coarse. The Claude API's beta List Bundle Credentials endpoint (`GET /v1/organizations/claude_tag/bundles/{bundle_id}/credentials`) has four specific errors, and all four use HTTP status 403:

- `api_key_scope_missing`
- `claude_tag_writes_not_enabled`
- `compliance_configuration_restricted`
- `organization_level_scoped_api_key_required`

Each code arrives as the value of `error.details.error_code` in the response body. Dmitri can write one test for each of them. These four are not the complete set of possible failures, because any method can also return the Claude API's general HTTP errors, so his suite needs a fallback case as well.